Run your own evaluations before borrowing a prompting technique from one Claude model for another. If advice in Anthropic's best practices mentions Claude Opus 4.8 and your application uses Claude Sonnet 5, regard the advice as measured on Claude Opus 4.8 and test it on your side first. Advice with no model attached has a wider reach, covering current Claude models, including Claude Haiku 4.5 and Claude 4.6 and later models. The dividing line is whether the technique names a model.